# Comparison: `mcp_oauth` and `static_bearer` in an Anthropic Vault Credential

The `anthropic_beta_vault_credential` data source belongs to the Anthropic Terraform provider (public beta). It reports a credential's authentication configuration in a read-only attribute called `auth`, which has three nested attributes: `environment_variable`, `mcp_oauth` and `static_bearer`. The last two both name an MCP server, and they differ in how much else they expose.

| Attribute | `auth.mcp_oauth` | `auth.static_bearer` |
|---|---|---|
| `mcp_server_url` | Yes (String, Sensitive) | Yes (String, Sensitive) |
| `expires_at` | Yes | No |
| `refresh` | Yes | No |

**What they share.** In both cases, `mcp_server_url` is the URL of the MCP server that the credential authenticates against, and the schema marks it Sensitive. For `static_bearer`, that URL is the only attribute.

**What `mcp_oauth` adds.** The `expires_at` String states when the credential's access token expires, in RFC 3339, and it is absent if the expiry isn't known. The `refresh` attribute holds the refresh token configuration, if the credential supports token refresh.

**Inside `refresh`.** Five attributes describe how the access token is renewed, and none has a counterpart under `static_bearer`:

- `client_id` is the OAuth client ID used when refreshing the access token.
- `token_endpoint` is the token endpoint URL used for the refresh, and it is marked Sensitive.
- `scope` is the OAuth scope for the refresh request.
- `resource` is the OAuth resource indicator.
- `token_endpoint_auth` is a further set of nested attributes.

Counting these, `mcp_oauth` carries two Sensitive attributes (`mcp_server_url` and `refresh.token_endpoint`), while `static_bearer` carries one.